**Remote Control and self-hosted environments for heavy Claude Code workloads**

Remote Control and self-hosted environments are the two options for work that exceeds the resource limits of Anthropic-hosted Claude Code cloud environments. Remote Control connects the web and mobile interfaces to a Claude Code session on your own machine, so the job runs on your hardware. A self-hosted environment keeps the work in a cloud session but places it on compute that your organization operates.